A paralegal's assignment touches documents saved on her laptop, contracts stored in Box and files kept in iManage, and moving material among them by hand would take her afternoon. Claude Cowork is built for such work. It is a desktop application in which Claude works across local files and connected apps to complete multi-step matters. Claude can read and write local documents, call connected services like iManage, NetDocuments, Box and Microsoft 365, and coordinate the work across those files and apps. A single task in Cowork can run for minutes or hours, and the lawyer reviews the output once it is done. An example request from Anthropic's legal industry guide reads: "Review the data room contracts in Box, flag material issues, and produce a diligence summary."